**Work begins immediately in a forked Slack thread**

Claude does not wait for a further message once a conversation has been forked into a new Slack thread. It starts at once on the text supplied with the request, so that text should state the task to be done. Supplying it is mandatory. In Claude Tag (Claude in Slack), this text is the prompt of the `!fork` command, which is available in public-channel threads that Claude has joined.

```text
@Claude !fork answer the side question about the release date
```